# Programming exercise: model Claude Tag inheritance in Python

**Task.** The Claude Tag API (beta, Claude Enterprise organizations only) resolves each setting separately across three levels: the Slack channel, its workspace and the organization's Slack defaults. Write a local function that predicts the value that applies, given one dictionary of stored values per level. Ignore code channels and channels shared across an Enterprise Grid, which can have an extra level.

**Solution.**

```python
FALLBACKS = {
    "enabled": True,
    "model": None,
    "environment_id": None,
    "guest_policy": {"type": "restrict"},
}

def resolve(channel, workspace, slack_defaults):
    levels = [channel, workspace, slack_defaults]
    result = {}
    for name, fallback in FALLBACKS.items():
        values = (level.get(name) for level in levels)
        result[name] = next((v for v in values if v is not None), fallback)
    texts = [l["instructions"] for l in reversed(levels) if l.get("instructions")]
    result["instructions"] = "\n\n".join(texts) or None
    result["reply_mode"] = channel.get("reply_mode")
    return result
```

**Discussion.**

1. The loop runs per setting. Four settings take the nearest level's value independently, which lets a channel turn Claude on inside a workspace that turned it off while keeping that workspace's model.
2. The test is `is not None`, because `False` is a real value for the boolean `enabled`. Claude is on only by fallback when every level leaves it unset, or when the nearest value is `true`.
3. `guest_policy`, which sets what Claude does while a Slack guest is in the channel, ends at `{"type": "restrict"}` when no level has one.
4. `instructions` reverses the list: Slack defaults, workspace, then channel, separated by a blank line, or `null` if all are empty.
5. `reply_mode`, the object for how Claude takes part in the channel, never consults broader levels. It is `null` when the channel stores none.